**Q: I switched on compaction and the memory tool in my Claude API agent with default settings. Am I done, or is there more to it?**

The defaults get you started, but they are not the end of the work. The quality of a compaction summary and the usefulness of what lands in memory both depend on guidance that you provide. For compaction (`compact_20260112`, beta header `compact-2026-01-12`), which condenses a long conversation into a lossy summary, you can replace the default compaction prompt to preserve what your agent needs; `instructions` is one of its configurable options. For the memory tool (`memory_20250818`), which stores notes outside the context window, guide what the agent writes to `/memories`.